**Questions and answers before adding Automox to Claude**

*What is the Automox plugin?*
It is the official Automox MCP (Model Context Protocol) server, listed in the Claude marketplace and delivered as a Claude Desktop Extension. It links Claude to your Automox environment so that you can manage devices, patches and policies by talking to the Automox console in natural language.

*Which tools deal with devices and groups?*
For devices, the tools include `advanced_device_search`, `batch_update_devices` and `delete_device`. Groups are covered by tools such as `create_server_group` and `check_group_exclusion_status`. There are also `create_saved_search` and `create_zone`.

*Are there tools for auditing and pulling data?*
Yes. Two tools carry the audit name, `audit_events_ocsf` and `audit_trail_user_activity`, and `create_data_extract` is named for data extracts.

*What about integrations and API keys?*
The server has `create_webhook` for webhooks. Key management includes `create_global_api_key`, `delete_global_api_key` and `create_user_api_key`.

*Do some tools delete things?*
Several have delete in their names. Besides `delete_device` and `delete_global_api_key`, the server includes `delete_action_set` and its bulk counterpart, `delete_action_sets_bulk`.

*Is there a read-only option?*
The server supports a read-only mode. It is set through optional configuration.

*Can tool loading be adjusted?*
Modular tool loading is supported as well, and like read-only mode it comes through optional configuration.